Refusal-fallback examples in Anthropic's SDK repositories are runnable programs about falling back after a refusal, and they span three topics. The first is client-side middleware registration, the second is fallback state, and the third is the server-side `fallbacks` parameter. They are located under `examples/` in the GitHub repositories for Python, TypeScript, Java, Go, Ruby, C# and PHP. The Rust repository does not include them.